**Reviewing agent changes like code changes**

A team that wants an edited system prompt or a new environment to show up as a diff in its repository has to store those Managed Agents definitions as files. The recommended layout gives every agent, environment, memory store, vault and deployment its own file and every skill its own directory. The Anthropic CLI command that pushes them to the Claude API is `ant apply`. Versions of `ant` older than 2.18.0 can turn down some agents and deployments, so 2.18.0 is the required minimum, and `ant --version` reports what is installed.